A build engineer maintains Linux and Windows machines for two teams, each of which keeps its Claude Code plugins in its own folder. She needs both folders picked up, and she remembers a session that once sat waiting on an API response with no end.

Since Claude Code 2.1.79, the `CLAUDE_CODE_PLUGIN_SEED_DIR` environment variable supports multiple seed directories. She lists both folders in the one value, separated by the platform path delimiter: `:` on Unix and `;` on Windows.

The hang was addressed in that release too. Claude Code has a non-streaming API fallback for when streaming fails, and 2.1.79 gave it a 2-minute per-attempt timeout to prevent sessions from hanging indefinitely. Version 2.1.83 later raised the fallback timeout from 120s to 300s locally.